**I have a folder of Markdown notes plus a few .docx and .xlsx files. Which ones can go into a Claude `document` block untouched?**

The Markdown notes can. Plain text files such as .txt, .csv, and .md work directly in `document` content blocks once you upload them to the Files API with MIME type `text/plain` and reference them by `file_id`. With the Python SDK:

```python
client = anthropic.Anthropic()

with open("/path/to/notes.md", "rb") as f:
    file_upload = client.files.upload(file=("notes.md", f, "text/plain"))
```

The Word and Excel files need a step first. Binary formats such as .docx and .xlsx are not supported in `document` blocks, so convert each one to text or PDF before sending it.